**Leftover workspaces that the upgrade can erase**

An architecture firm runs self-hosted Claude Managed Agents 0.16.0 on Kubernetes. Staff have a habit of deleting finished sessions and then pulling drawings from the storage volumes left behind. A database restore last spring also dropped a few sessions whose volumes still exist. The firm is scheduling its move to 0.20.0.

Those leftovers are at risk. An upgrade on Kubernetes from 0.16.0 or earlier can permanently remove the `/workspace` volumes belonging to two kinds of session: ones that were deleted, and ones that were lost in a restore. The firm has both kinds.

Timing decides whether the files survive. The copying has to happen while the old release is still running, so the team goes through those volumes and saves every needed drawing elsewhere ahead of the maintenance window.